**When progress updates don't prevent a timeout**

Accountants ask Claude on the web to email the month's invoices, and the `send_invoices` tool on a remote MCP server needs about 10 minutes. The call times out, and adding progress updates, the short messages that report how far the tool has come, would not be enough to fix it. What stops the call is a cap on total duration: four minutes per call to a remote MCP server. That cap is the Claude app's limit on the web and desktop.